Each Monday, a university's content editor named Ilya pastes the same brand rules and sample posts into a new Claude chat before asking it to rework that week's article. He keeps the boilerplate in a notes file and sometimes forgets a piece.

For recurring work like this, a Claude Project on Claude.ai is the fit. Ilya creates one called, for example, "Content Production". Into Project Knowledge, the Project's reference material, he puts the brand guidelines, past examples and platform best practices. He then adds project instructions about maintaining brand voice, such as:

```
Keep our brand voice: casual but expert, specific not generic.
```

From then on he runs each weekly repurposing request inside that Project. With the guidelines, examples and instructions already in place, every repurposing task goes faster and comes out more on-brand.